The Anthropic Terraform provider offers three resources for Claude Tag, whose API is in beta and limited to Claude Enterprise organizations:

* `anthropic_beta_claude_tag_slack_channel` handles a channel's setup, settings, and removal.
* `anthropic_beta_claude_tag_slack_workspace` handles a Slack workspace's settings.
* `anthropic_beta_claude_tag_bundle_target` represents a Bundle target, which attaches a Bundle to a channel or workspace.